The `token` field of `JoinSessionConfig` carries the Video SDK session token in the Flutter session join pattern of the Zoom plugin for Claude (anthropics/knowledge-work-plugins). That token is a JWT (JSON Web Token), and the backend signs it. The app's part is to place the signed value in the configuration, where the plugin's example shows a placeholder:

```dart
final joinConfig = JoinSessionConfig(
  sessionName: 'my-session',
  token: '<VIDEO_SDK_JWT>',
  userName: 'Mobile User',
  audioOptions: {'connect': true, 'mute': true},
  videoOptions: {'localVideoOn': true},
);
```